**My `--permission-prompt-tool` returned `allow`, but Claude Code denied the MCP call anyway. Why?**

The tool's MCP server has most likely flagged it by setting `_meta["anthropic/requiresUserInteraction"]` to `true`, which means the permission prompt must reach a person. When Claude Code runs in non-interactive mode with `--permission-prompt-tool`, an `allow` that the prompt tool returns for a flagged tool gets converted to a deny. The message that comes with it reads:

```
MCP tool requires user interaction; not supported via --permission-prompt-tool
```

Only flagged tools are affected, and the same server's other tools keep their normal permission behavior. If you need to approve such calls from your own application, the Agent SDK's `canUseTool` callback receives them and can approve them, on the expectation that your application shows them to a user.